**I'm new to this. IT says cookie import is enabled for our Claude Desktop on 3P. How do I pull my logins over from Chrome?**

Open the built-in browser pane's menu in Claude Desktop on third-party (3P), version 20.12914.0 or later, select **Import cookies…**, then pick the browser and the websites. Check the list before you confirm, because all websites start out selected, banks and email included, and Claude can use imported sites as you. For Chrome, Edge, and Brave, the import also copies each website's local storage, since some sites store sign-ins there. If you're on Windows, Chrome won't work as a source: only Firefox's cookies can be imported on that platform.